`auto_paging_each` is the iterator to call on the result of `client.messages.batches.list` in the Claude API Ruby SDK. Together they list Message Batches, passing each one to a block. Listing differs from `retrieve`, `cancel` and `results_streaming` in that the call needs no batch ID to begin with.

```ruby
client.messages.batches.list.auto_paging_each do |batch|
  puts batch.id
end
```